**What does a backend need to support before it can receive traces from the Claude API?**

It has to accept the OpenTelemetry Protocol, usually shortened to OTLP. The Claude API and the Anthropic SDK trace requests with OpenTelemetry, a vendor-neutral standard, and any OTLP-capable platform can take those traces. Anthropic does name partner platforms, such as Datadog and Langfuse, but partner status is not a condition for receiving data.

Support for the GenAI semantic conventions helps as well. Claude's spans (the individual steps of a trace, like a model request or a tool use) carry attributes from those conventions, so a platform that understands them recognizes the spans with no extra setup.